**Three mistakes to avoid when making a Claude agent fast**

Managed Agents supports fast mode, the opt-in that raises output tokens per second at premium pricing, but habits from the Messages API can lead to wrong configurations.

**Mistake 1: putting the setting where the Messages API puts it.** A Messages API call carries `speed: "fast"` on the request itself (Microsoft Foundry is the exception, where `speed` is left out). Managed Agents reads it from another place: set `speed: "fast"` on the agent's model object.

**Mistake 2: assuming that a platform with fast Messages API calls also has fast agents.** Only two platforms list fast mode for Managed Agents:

| Platform | Model | Status |
| --- | --- | --- |
| Claude API | Claude Opus 5.5 | Available |
| Claude API | Claude Opus 5 | Research preview |
| Claude Models on Google Cloud (Anthropic managed) | Claude Opus 5.6 | Available |
| Claude Models on Google Cloud (Anthropic managed) | Claude Opus 5.5 | Available |

Claude Models on Google Cloud (Google managed) and Microsoft Foundry list fast mode through the Messages API alone.

**Mistake 3: treating support as a property of the model.** Claude Opus 5.6 shows why this fails. Through the Messages API it runs fast on either Google Cloud platform. Through Managed Agents it runs fast only on the Anthropic managed one. On the Claude API and on Microsoft Foundry, it has no fast mode listing through any API. One model thus yields different answers as the platform or API changes.

A reliable check names three things at once: the model, the platform and the API. Fast mode covers select models only, and each such triple comes with its own status and its own answer on whether a beta header is required.